Thousands of dense pages have landed on the desk of a junior lawyer, and the partner wants a recommendation that depends on linking a clause in one file to a figure in another. Hebbia builds its AI platform for this kind of work. Anthropic's case study on Hebbia says the company uses Claude to power its platform, which analyzes vast amounts of complex documents and generates actionable insights. The case study describes the challenge as one that knowledge workers face across industries but calls it particularly acute in finance and law. In those fields, workers must analyze thousands of dense documents to make critical decisions, and those decisions require multiple steps of reasoning. The lawyer's assignment fits that description, since the answer has to be reasoned out across many documents.